A freelance app builder working for a chain of gyms has been handed a campaign link for the client's Zoom Virtual Agent. She isn't sure where in the iPhone app that link should be opened or how the page receives its settings.

The `virtual-agent/ios` skill in the partner-built Zoom plugin, part of Anthropic's knowledge-work-plugins repository, describes both steps in its integration model. First, the app loads the campaign URL in a `WKWebView`, the web view that hosts the agent. Second, it injects the configuration object `window.zoomCampaignSdkConfig` using `WKUserScript`, the mechanism the skill names for script injection.

Timing matters for that second step. One of the skill's hard guardrails is to register scripts and handlers before web interaction, so her `WKUserScript` should be in place before anyone starts using the page.